Signed in through the CLI and about to send a customer's Messages API request on Claude Platform? The request follows the workspace that your credential acts on, and picking the wrong one can leave Enterprise Frontier Safeguards (EFS) off even though the call succeeds. Select the EFS workspace by signing in under a CLI profile for it. Make that profile active, then verify the result:

```bash
ant profile activate <profile>   # activate the workspace's profile
ant auth status                  # confirm
```